**Incident review: a support assistant that could not open its own help links**

*Setup.* A support assistant ran on `claude-opus-5-6` through the Claude Messages API with the web fetch tool (`web_fetch_20250910`), which retrieves webpages and PDFs. Its system prompt listed help-center URLs, and a client-side ticket tool (one the application executes itself) returned attachment links.

*Failure 1.* Fetches of the help-center URLs returned `url_not_in_prior_context`. For security reasons, web fetch accepts only URLs that already appeared in one of three places: a user message, a client-side tool result, or an earlier web search or web fetch result. The system prompt is not one of them. Neither is Claude's own output, nor are the results of other server-side tools such as code execution, the MCP connector or tool search. The team fixed this by repeating the help-center URLs in a user message.

*Failure 2.* Attachment links came from an allowed place yet returned `url_not_allowed`. Each link appeared to contain an API key. Web fetch refuses a URL that seems to carry a credential, such as a key or password, unless the credential appears in the system prompt or in the text of a user message. Appearing only in a tool result does not count. Including the link in a user message made it fetchable.

*Note for on-call staff.* `url_not_allowed` has causes beyond credentials. Domain filtering rules trigger it, including the organization's own settings, and so do Anthropic-side restrictions such as private addresses and `robots.txt`. Check which rule applies before moving a link into a user message.